**Q: We don't want to turn Claude Code on for all of engineering at once. Is there announcement copy for a small first group?**

Yes. The Claude Code communications kit, Anthropic's set of draft rollout messages, includes a pilot / early-access variant of the launch announcement. It is meant for a phased rollout and goes to the pilot cohort only, under the subject line "You're in the Claude Code pilot."

The message asks pilots to use Claude Code on at least one real task that week and then drop a note in `#claude-code-pilot` covering what worked, what was annoying, and what surprised them. It also tells them that their feedback decides how the rollout to everyone else goes. Treat it as draft copy: rewrite it in your organization's voice and replace placeholders like [company] before sending.